**Q: For a health product, the product-legal launch review is only going to care about HIPAA, isn't it?**

HIPAA is one item among several. The launch-review skill in Anthropic's claude-for-legal repository has a health overlay, which is a list of sector regimes that Claude raises alongside the base review questions. It lists HIPAA on the condition that the company is a CE or BA. It also lists FDA SaMD / clinical decision support / general wellness exemption and state health-privacy laws (WA MHMDA, NV SB 370, CT HIPAA-analog). For non-HIPAA entities, it lists the FTC Health Breach Notification Rule.